**How do I hand Claude Cowork my files for a campaign brief, and where does the finished brief end up?**

Set a working folder. Drag the strategy notes, your brief template, and the brand guidelines into one folder on your computer, then give Claude access to it in the Claude desktop app. A folder for a spring launch might look like this:

```
Campaigns / Spring-Launch
  strategy-notes.docx
  brand-guidelines-2026.pdf
  brief-template.docx
```

Claude reads its context from that folder and writes the formatted brief and the kickoff deck back to it. The outputs sit next to the files they were built from, so the campaign folder is complete from day one.